**Does the redirect status code matter after my connector's permission form? I normally use 307.**

It matters here. Use 302 or 303 for any redirect that follows the permission form, because a 307 passes the form's contents on to the client.

In the beta flow for signing up with Claude from a connector, this redirect completes the authorization request that Claude sent your server. Send the browser to that request's `redirect_uri`, carrying your authorization code and Claude's `state`, not the `state` from your own sign-in request. Do it only when you saved Claude's request less than 30 minutes ago. Past that point Claude refuses the redirect, so ask the person to connect again from Claude.